**`TranscriptionMessage`**

`TranscriptionMessage` is the struct into which the partner-built Zoom plugin's Windows Video SDK example (Anthropic's knowledge-work-plugins repository) copies each live caption before passing it to a user-supplied `std::function` handler.

```cpp
struct TranscriptionMessage {
    std::wstring speakerName;
    std::wstring text;
    bool isFinal;
    unsigned long long timestamp;
};
```

Its `isFinal` field is true when `info->getMessageType()` equals `ZoomVideoSDKLiveTranscriptionOperationType_Complete`, where `info` is the caption object delivered by the SDK.